A VP of data pasted his API key into a file the night before an agent-building session and assumed he was ready. He had typed it into `.env.example`, and he would otherwise have found out only once the clock was running.

The Claude Agent SDK workshop (anthropics/agent-sdk-workshop, for the Python SDK) includes a script for this moment:

```
./workshop check
```

It catches setup issues before the timed exercises begin, including a wrong Python version, a missing key, and having edited `.env.example` instead of `.env`. His mistake is the third one. The fix is to create the real file and paste the key there:

```
cp .env.example .env
```

Attendees are meant to start with `./workshop check`, so a facilitator can ask everyone to run it before any exercise opens.